**Outgrowing the notebook**

Devon writes prompts for a recipe site's cooking assistant. He began with one prompt and a dozen test questions in a Jupyter Notebook. Now he juggles many prompt variants and hundreds of questions, and he picks winners by gut feeling because rerunning cells has become tedious.

The Claude Cookbook guide "Retrieval augmented generation" (July 2, 2024) advises measuring prompt performance empirically, going beyond evaluations based on "vibes." It calls a Jupyter Notebook a great way to start prompt engineering, so Devon's first step was sound. As datasets grow larger and prompts more numerous, however, tooling that scales becomes important.

The tool that the guide turns to is Promptfoo, an open source LLM evaluation toolkit. Devon can use it to build automated test suites that compare his prompts against one another. The guide's Promptfoo material starts in its `./evaluation` directory.